# A pairing session: raising effort broke a Claude request with thinking off

Two engineers look at a Messages API request to Claude Opus 5 that began returning a 400 error after its effort, the setting for how much work goes into the response, moved from `high` to `max`.

```json
{
  "model": "claude-opus-5",
  "thinking": {"type": "disabled"},
  "output_config": {"effort": "max"}
}
```

**Ines:** I checked `capabilities.thinking.types` in the Models API first. Why does this fail?

**Tom:** That field covers support for each type, one key at a time. Something else in the request can still cause a rejection, and here it's effort. Opus 5 and Haiku 5.5 allow `"disabled"` only at `low`, `medium`, or `high`.

**Ines:** Which models accept `"disabled"` without that condition?

**Tom:** Sonnet 5, Opus 4.8, Opus 4.7, Opus 4.6, Sonnet 4.6, Opus 4.5, and Haiku 4.5.

**Ines:** What if we move to Opus 5.5?

**Tom:** It returns a 400 error for `"disabled"` outright. So do Fable 5.2, Mythos 5.2, Opus 5.6, Sonnet 5.6, Sonnet 5.5, Fable 5.1, Mythos 5.1, Fable 5, Mythos 5, and Mythos Preview.

**Ines:** Doesn't Sonnet 5.5 have an alternative?

**Tom:** It has `{"type": "between_tools"}`, which drops up-front thinking and returns progress updates with text. No other model accepts it, and it takes no extra fields. The ceiling is the same, though: `xhigh` or `max` gets a 400 error.

**Ines:** Then on Opus 5 we either go back to `high` or let it think.